Halfway through a provisioning run, Sam's script timed out while adding a network rule, and he could not tell whether the rule had been saved. His workaround was to stop the job and check by hand.

That pause is unnecessary with Create Bundle Domain, the beta Claude API endpoint `POST /v1/organizations/claude_tag/bundles/{bundle_id}/domains`, which adds an allow or block rule (a Bundle Domain) to a Claude Tag Bundle. After a timeout or a 5xx response, the same request can go out again. If the first attempt did store the rule, the repeat is answered with HTTP 409.

The matching code, found in `error.details.error_code`, is `domain_already_exists`. It signals that the Bundle has another Bundle Domain with an identical `match` and `action`. Sam's script can resend the request and read that 409 as a sign that the rule is in place.